While reviewing a colleague's draft IAM policy for Claude Code on Amazon Bedrock, Tomás notices it contains only permissions for calling models. He remembers something about subscriptions but worries about letting developers subscribe to anything in AWS Marketplace. The policy for Claude Code has a second statement for this, and it comes with a condition:

```json
{
  "Sid": "AllowMarketplaceSubscription",
  "Effect": "Allow",
  "Action": [
    "aws-marketplace:ViewSubscriptions",
    "aws-marketplace:Subscribe"
  ],
  "Resource": "*",
  "Condition": {
    "StringEquals": {
      "aws:CalledViaLast": "bedrock.amazonaws.com"
    }
  }
}
```

The statement allows two actions, `aws-marketplace:ViewSubscriptions` and `aws-marketplace:Subscribe`. Its `Resource` is `"*"`, but the `StringEquals` condition restricts it to cases where `aws:CalledViaLast` equals `bedrock.amazonaws.com`. Tomás adds it to the policy's `Statement` array next to the statement that grants the `bedrock:` actions, keeping the condition exactly as written.